Reloading, restarting or opening from session history brings a plan mode session back in plan mode in the Claude Code VS Code extension, as of version 2.1.335 (December 3, 2026). Users of the new look who want Effort or Ultracode find them in the model menu and the `/` menu, because that release left only modes in the mode menu. Anyone hunting for "Edit automatically" should know it was relabeled to agree with Desktop and the terminal, and reads "Accept edits".